Making Anthropic trust GitHub Actions tokens for workload identity federation starts with the right credential: an OAuth access token scoped to `org:admin`, which `ant auth login --scope org:admin` or a workload identity federation rule provides. An Admin API key will not work. Place that token in the shell variable below, even though it is called `ANTHROPIC_API_KEY`, and send:

```bash
curl https://api.anthropic.com/v1/organizations/federation_issuers \
    -H 'Content-Type: application/json' \
    -H 'anthropic-version: 2026-10-21' \
    -H "Authorization: Bearer $ANTHROPIC_API_KEY" \
    -d '{"issuer_url": "https://token.actions.githubusercontent.com", "name": "github-actions"}'
```

This is the Claude API's beta Create Federation Issuer request.